**Why are our server-delivered update values ignored by Claude Desktop?**

*Our MDM profile holds only app-behavior keys, including some update controls. We deliver related values from the server, and the app seems to skip them.*

That can be expected. When a Claude Desktop MDM (device management) profile contains only app-behavior keys, the app ignores user or server values that could undo these four update keys:

- `disableAutoUpdates`
- `installedUpdateEnforcementHours`
- `autoUpdaterEnforcementHours`
- `autoUpdaterIdleRestartHours`

If you use any such values, set them in the MDM profile itself instead of relying on users or a server to supply them.